The CodeRabbit plugin for Claude Code does more than report findings from a code review: it can also apply recommended fixes automatically. This ability has a condition. According to the plugin's Claude marketplace listing, fixes can be applied automatically when code generation instructions are available. The reviews that produce these recommendations are AI-powered and run directly in Claude Code.